**New hire has the organization "user" role. What now?**

*Invited her to Claude Platform as a user. She'll work in two of our project workspaces. Anything else to do, and what are my options?*

Yes: add her to both workspaces yourself. People whose organization role is user or developer don't join workspaces automatically the way organization admins and billing members do, so each workspace needs its own manual addition. In each one you choose from four roles:

- Workspace Admin
- Workspace Developer
- Workspace Limited Developer
- Workspace User

Workspace Billing isn't among the choices, because it's inherited from the organization `billing` role and can't be assigned. The default workspace is handled differently: it has no member list, and access to it follows each member's organization role.